**If admin endpoints ignore workspaces, why would I supply a workspace ID?**

*Feels contradictory. Our `org:admin` federation rule is enabled for all workspaces and we drive it with `ant`.*

The requirement comes from the rule's configuration. `ANTHROPIC_WORKSPACE_ID` is needed only when a Claude Workload Identity Federation rule is enabled for all workspaces or for more than one. The `org:admin` endpoints ignore the binding even then.

Your rule falls into that case, and the `ant` CLI handles it differently from the SDK. The CLI carries the workspace into the token exchange only by way of a federation profile, and the `--workspace-id` flag never gets there. Create a federation profile that sets `workspace_id`, then put that profile's name in `ANTHROPIC_PROFILE`.